The social-content-engine skill in Anthropic's small-business plugin has a recovery procedure for a batch in which one Canva design fails through a job error, an expired preview URL or a rendered placeholder. Claude regenerates just that design with the correct `asset_id`, then re-exports and re-verifies it. The batch is presented only once every design in it has a permanent, verified preview. If the second attempt also fails, Claude asks the owner whether to skip the design, swap the template or try a different photo.